Yuki's tool for checking a GitHub plugin marketplace against claude.ai prints only the HTTP status when a call fails. After seeing a bare 403, she wants the tool to show something more precise.

For Validate Plugin Marketplace Repository (`POST /v1/organizations/plugin_marketplaces/validate_repository`), the place to look is `error.details.error_code` in the response body. The endpoint can return HTTP status 403 with `sandbox_egress_restricted` as the value of that field. It can also return the general HTTP errors that any Claude API method can return, so her tool should print the code alongside the status and still handle other failures.

An error response is different from a failed validation. A missing or private repository, or an unknown branch or commit, comes back as a report with `valid: false`.

As part of the Plugins API, the endpoint works for Claude Enterprise organizations only, not for Claude Platform (Claude Console) organizations or organizations with HIPAA readiness enabled.